**Interrupts and missing workflow run events**

An interrupt weakens what a client can expect from the events of a workflow run, the execution of an agent-written program in Claude Managed Agents (beta). The pause that follows an interrupt might arrive without `workflow_run.status_idle`. The later resume might arrive without `workflow_run.status_running`. The agent's usual turn to read how the run ended might not come either. In that case, send a `user.message`, or take the outcome directly from `result` on `workflow_run.status_ended`.